**`= error` and `= incomplete`**

`= error` and `= incomplete` are comparisons in a Claude Approvals condition that read how a classifier run ended when it produced no answer. A classifier is a question about a pull request whose answer a rule can depend on. These two forms look at the run's ending instead of one of the classifier's answers:

```text
"repo/change_risk = error"
```

Here `repo/change_risk` is a custom classifier defined in the repository. Claude Approvals is in public beta on Team and Enterprise plans.